A poetry magazine's web editor used the `ant` CLI with an Anthropic API key for months. The magazine now wants submission summaries to run through Amazon Bedrock, and she needs proof of where her commands go.

The latest `ant` targets Bedrock's `bedrock-runtime` endpoint when `ANTHROPIC_BEDROCK_REGION` is set or `--bedrock-region` is passed. Several settings outrank the region and can send the request elsewhere, so they must be unset:

- `ANTHROPIC_API_KEY` and `ANTHROPIC_AUTH_TOKEN`
- an `ant` profile chosen by `--profile` or `ANTHROPIC_PROFILE`
- Workload Identity Federation variables
- settings for other cloud platforms

Her old `ANTHROPIC_API_KEY` is the first to clear. She then runs the status check with the same region setting that her real commands use:

```bash
ANTHROPIC_BEDROCK_REGION=us-west-2 ant auth status
```

The setup is right when the `Bedrock` row is marked `(active)`.